Several sandbox environments mean several Helm upgrades when you move self-hosted Claude Managed Agents on Kubernetes to a new release. First rule out the exception: a cluster on GKE 1.36.3-gke.1767000 or later whose sandboxes are on the `v1alpha1` API uses GKE-version-specific steps. Every other cluster repeats one command per environment, changing the release name, the namespace, and the sandbox values file each time. Here the release and namespace are both `cma`, and the chart is the sandbox chart, `kubernetes/chart`:

```bash
helm upgrade cma kubernetes/chart --namespace cma -f cma-values.yaml --wait
```